# Design note: retry policy for security posture requests

A client that polls the Claude Compliance API endpoint `GET /v1/compliance/organizations/{organization_id}/security_posture` meets two kinds of incomplete outcome: HTTP errors, and successful responses in which attestation comments were not read, as reported by the `comments_status` field. Only some of them are worth repeating.

## HTTP errors

A 503 whose `error.details` contains the `error_code` `posture_evaluation_failed` signals an evaluation that could not be completed. The client waits for the time given in `Retry-After` and then calls again. No other error on this endpoint has an `error_code`, so parsing must not expect one elsewhere.

A 504 signals an evaluation that ran out of time, and the request can be sent again. A 429 is a different matter: the request exceeded a rate limit.

A 404 calls for a look at `organization_id` and the key. Either the ID names no organization, or the API key cannot read the organization, or that organization's security controls are not available. An alert should list all three causes.

## Responses without comments

With `comments_status` `unavailable`, comments could not be read this time. A later request may get them, but the client should limit its attempts, because certain causes persist. One is a customer-managed encryption key of the organization that cannot be used.

With `requires_organization_key`, retrying is useless. The key was not created in the organization (it may have been created for the parent organization), and only a key created in the organization can read its comments. Every `comment` is null, while `attested_by`, which identifies who attested, is returned as it is to a key created in the organization. Whether the endpoint returns comments for that organization at all remains unknown from this value.